**I hold back on asking Claude Duet for things because I can't tell what it's able to do. Also, it always checks with me before acting, right?**

Describe the outcome you're after anyway, even when you doubt it's possible. With your apps connected, Claude Duet, a proactive agent, chooses what the job calls for: it might create a file, schedule a meeting, or reason through an idea with you.

Your second assumption needs correcting. Claude Duet is designed to request your approval ahead of important steps, but it won't always ask first. Don't count on seeing an approval request before every action it takes.